**Semantic retrieval of Zoom meeting content**

Recap-oriented results with AI summaries and linked assets form one useful family of Zoom meeting search results, and recording-oriented results for retrieving content after a meeting form the other. Both come from a search that goes beyond filtering on meeting titles, reaching semantically into meeting content, assets linked to recaps and artifacts linked to recordings. The partner-built Zoom plugin for Claude identifies this tool on the Zoom MCP (Model Context Protocol) server as `search_meetings`.